Lesson 5 of Claude Academy's AI Fluency for Students course, "Being the human in the loop," sets four learning goals. Learners should come to understand what being "the human in the loop" means in AI interactions. They should be able to create a personal AI collaboration policy that reflects their values, and to develop guidelines for responsible AI use in their academic and professional life. The fourth goal is to build a framework for continued growth in AI Fluency.